**How to make session budgets reflect your own rates (self-hosted Claude Managed Agents)**

A session budget is checked against the session's cost, and a self-hosted Claude Managed Agents server computes that cost from two pricing settings. Suppose your gateway exposes a model called `acme-sonnet` at $3 per million input tokens and $15 per million output tokens, and you want each hour of session time to count for 25 cents.

1. **Price the model.** `pricing.models` maps a model ID to `input` and `output` prices in US dollars per million tokens. It has no environment variable, so it belongs in the settings file. Its defaults are Anthropic's list prices as of your server's release, and any model you don't list keeps its default.

2. **Price the time.** `pricing.session_runtime_per_hour` (`CMA_PRICING__SESSION_RUNTIME_PER_HOUR`) is the US dollar price of each hour that a session runs. It is `"0"` until you change it.

3. **Quote every price.**

   ```yaml
   pricing:
     models:
       acme-sonnet:
         input: "3"
         output: "15"
     session_runtime_per_hour: "0.25"
   ```

4. **Restart and verify.** On Docker Compose, run `docker compose restart cma-server`, then confirm that `docker compose ps cma-server` shows `healthy`, since the restart succeeds even when the server can't start.

Step 1 isn't optional for `acme-sonnet`. A session can't take a budget when one of its models lacks a price, and an added or mapped ID that doesn't begin with a known model's ID needs an explicit one.

Watch the units: these prices are in dollars, while a budget's amount is in cents, so `"500"` means $5.